Recovering from a failed run on a service account or federation rule takes two steps, and neither edits Terraform state. First, change the credential on the `provider "anthropic"` block responsible for those Claude API resources. Second, plan once more and read the result: a proposal to create a resource means that it truly is gone. With the beta `anthropics/anthropic` provider, the replacement credential needs the `org:admin` scope, and `terraform state rm` stays unused.